**I'm new to protocol writing and trying the clinical-trial-protocol skill in anthropics/healthcare. I assumed the synopsis would be a few paragraphs of prose, like an abstract. Is that what it writes?**

No, it is a table. Anthropic's clinical-trial-protocol skill has Claude build the Synopsis, Section 1.1 of the protocol, in a two-column format with the headings Field and Content. The table has 12 rows, in this order:

1. Title
2. Short Title
3. Protocol Version and Date
4. Study Description
5. Objectives
6. Endpoints
7. Study Population
8. Phase
9. Description of Sites
10. Description of Study Intervention(s)
11. Study Duration
12. Participant Duration

Some prose appears inside the cells, such as the 3-5 sentence Study Description, while Objectives and Endpoints are bulleted lists.